`max_items` is an optional Number argument of the `anthropic_beta_environments` data source in the Anthropic Terraform provider. It sets the maximum number of items to fetch. If it is unset or set to 0, the data source fetches all items. The following line limits the result to at most 20 environments:

```hcl
max_items = 20
```